The staff at a family-run furniture store already use an AI chatbot from another company, and the manager, Helen, does not want to make everyone switch tools just to get some training. She wonders whether a course offered by Claude Academy would be useless to her team.

It remains usable. In the Claude Academy course "AI Fluency for small businesses", the examples feature Claude, Anthropic's AI assistant, but learners are welcome to work with any language model or AI chatbot they prefer. The reason is that the principles and skills in the course apply across different AI systems. Helen's team can follow the Claude examples and carry out the exercises in the chatbot they already have. The requirement is access to some language model for practice. Anyone on the team who wants to try Claude can create a free account at claude.ai.